**A placeholder where a document used to be**

Seeing a placeholder or resized images in place of an attached document or image is expected when you read a Safety Case's flagged message, since Anthropic can make that substitution. Three more alterations apply in the beta Safety Cases API: some URLs keep only their host, tokens for MCP servers are redacted, and thinking blocks are taken out. All four affect the stored request and response, which the read returns in `details.content`.